**Decision guide: is this a job for computer use in Claude Code?**

Claude Code can reach an app or service in several ways. Computer use, in which Claude controls the screen by clicking, typing, and taking screenshots, is the broadest of them and also the slowest. Claude therefore tries the most precise tool first.

| Situation | What Claude uses |
| :- | :- |
| You have an MCP server for the service | That MCP server |
| The task is a shell command | Bash |
| The task is browser work and Claude in Chrome is set up | Claude in Chrome |
| None of the above applies | Computer use |

Screen control is left for native apps, simulators such as the iOS Simulator, and tools without an API.

These tasks fit computer use:

- **Validating a native app.** Claude writes a Swift menu bar app, then launches it and clicks through its controls.
- **End-to-end UI testing.** Given a local Electron app and the request "test the onboarding flow," Claude opens the app, works through signup, and screenshots every step. You need neither a Playwright config nor a test harness.
- **Layout bugs.** Claude reproduces the problem, captures it, patches the CSS, and confirms the fix on screen.
- **GUI-only software.** Design tools, hardware control panels, and proprietary apps with no CLI or API belong here.

In the CLI, computer use requires macOS 14 or later and an interactive session. It is available on Pro, Max, and Ultra plans. Team and Enterprise have it in public beta, which requires v2.1.336 or later and an Owner turning it on for the organization.